A Node.js developer of an aquarium-care chatbot needs to be sure that a customer returning from the approval page belongs to a flow that his server started. His draft reuses the session ID for every attempt.

Claude Platform OAuth (beta; parameters can change) covers this in the pushed authorization request (PAR). `state` must be random, used once and no longer than 2,048 characters, and the app checks it on the callback. The request also carries PKCE values: `code_challenge_method` set to `S256`, and a `code_challenge` equal to `BASE64URL(SHA256(code_verifier))` without padding. The `code_verifier` is 43 to 128 characters long and is sent later, when the code is exchanged at the token endpoint.

```js
const crypto = require("crypto");
const state = crypto.randomBytes(32).toString("base64url");
const code_verifier = crypto.randomBytes(32).toString("base64url"); // 43 characters
const code_challenge = crypto.createHash("sha256")
  .update(code_verifier).digest("base64url"); // unpadded
```